**When a session's metrics appear on port 9464**

Port 9464 is where a session's child process serves its own Prometheus endpoint on a Claude Code self-hosted runner (public beta, Team and Enterprise plans), provided the runner leaves the child's metrics alone. Every session gets a separate child process that has separate OpenTelemetry metrics. Whether the runner changes the way those metrics are exposed depends on one setting: with a value above one it rewrites the exposure, and with the default value of 1 it doesn't. That setting is the runner's `--capacity` flag.